The Admin API on Claude Platform can configure a workspace's inference geography settings without the Console. In a Create Workspace or Update Workspace request, `allowed_inference_geos` (the geos the workspace may use) and `default_inference_geo` (the geo used when a request omits `inference_geo`) are nested inside the `data_residency` object. When updating, any field left out of the request retains its current value.